**From approved role spec to external job description**

After a role spec has been approved, an external job description can be drafted from it in Claude Cowork. The Human Resources plugin, which holds 9 skills for recruiting and other HR work, lists a skill for this step. Although its name mentions interviews, the skill described as drafting the external job description from an approved role spec is `/interview-prep`.